"Key Metrics Beyond Headline EPS" is a bulleted list of 3-5 items on page 2 of the report generated by S&P Global's earnings-preview-single skill. It names the specific metrics that will determine whether the quarter is good or bad, apart from the earnings-per-share figure. Every item states what the metric is, what consensus or management expects, and why it matters. The skill asks for specificity and gives this example: "Walmart Connect ad revenue growth (consensus ~30% y/y, 3Q was 33%)".